Nobody has touched the wine-pairing feature of a restaurant ordering app since it shipped on Claude Haiku 4.5. Now a new technical lead is sorting old features into "urgent" and "can wait", and she needs to know whether this one is about to lose its model.

Claude Haiku 4.5 was released on October 15, 2025. Its status is active (legacy): the model is still available, but it is no longer the current Haiku model. Its retirement will happen not sooner than October 15, 2026, which is an earliest date and not a scheduled shutdown.

The model to consider migrating to is Claude Haiku 5.5, the current Haiku model. What changes between the two is described in the migration guide at https://platform.claude.com/docs/en/models/haiku-5-5/migration-guide. One difference to plan for is thinking: Claude Haiku 4.5 uses manual extended thinking, while Claude Haiku 5.5 uses adaptive thinking.